**How does TurboTax access Claude? Direct from Anthropic or through a cloud provider?**

Through a cloud provider: Intuit integrated Claude via Amazon Bedrock. Three companies were involved, with Intuit working closely with both Anthropic and Amazon Web Services on the integration. Claude went into Intuit's AI financial assistant, named Intuit Assist for TurboTax, and the aim was to further boost filers' confidence. Anthropic's case study on Intuit says the company brought its years of domain expertise, its data set and its proprietary tax knowledge engine to the work.